**Decision guide: skill or MCP server?**

Anthropic's article "Extending Claude's capabilities with skills and MCP servers" (December 19, 2025) offers a short test for choosing between two ways of extending Claude. Skills are procedural knowledge that teaches Claude a way of working. Model Context Protocol (MCP) connects Claude to third-party tools through MCP servers. The article's test reads: "If you're explaining how to do something, that's a skill. If you need Claude to access something, that's MCP."

The questions below apply that test.

**Signs that point to a skill**

- Does the work take several steps and involve tools? The article's example is meeting prep that draws on multiple sources and then produces structured documents.
- Does consistency matter? Quarterly financial analyses that must use one methodology every time belong here, and so do compliance reviews with mandatory checkpoints.

**Signs that point to an MCP server**

- Does Claude need real-time data? Searching Notion pages, reading Slack messages and querying databases all fall in this group.
- Must Claude act inside an external system? Examples include creating GitHub issues, updating project management tools and sending notifications.
- Are file operations involved? The article lists reading from and writing to Google Drive and accessing local filesystems.
- Does the service lack native Claude support? An API integration through MCP is the recommended route.

Anthropic notes that the choice for a specific workflow isn't always obvious. Meeting prep shows why: reaching the Notion pages is an access problem, while turning them into structured documents is a matter of method, so one task can call for both.